A partner at a small engineering consultancy has signed a new customer. He wants to check that the company isn't already on file, add it if it is missing, and see who is in the firm's account and how the account is configured.

For this kind of housekeeping, the Harvest plugin for Claude lists these client, user and account tools:

```
create_client
list_clients
list_users
get_account_settings
```

The names map onto his steps: `list_clients` for the check, `create_client` for adding the new customer, `list_users` for the people and `get_account_settings` for the account's settings. Because the Harvest plugin acts as the signed-in person, it only sees or changes what the partner's own Harvest role and permissions allow.